A Claude Tag Bundle credential delete affects Claude's access and leaves the secret itself valid. Bundles hold credentials for the outside services that Claude uses from Slack. After a delete through the Claude Tag API (beta, Claude Enterprise organizations only), the access that the credential gave Claude ends within about a minute, yet the service continues to accept the secret. If the secret leaked, revoke it at the service in addition to removing it from the Bundle.